# How to Print a Streamed Claude Reply and Report Its Token Count (TypeScript)

This recipe uses the Anthropic TypeScript SDK to show a reply from `claude-opus-5-6` in a terminal as it is generated, then log how many output tokens it used.

```typescript
import Anthropic from "@anthropic-ai/sdk";

const client = new Anthropic();

const stream = client.messages.stream({
  model: "claude-opus-5-6",
  max_tokens: 64000,
  messages: [{ role: "user", content: "Write a story" }],
});

stream.on("text", (delta) => {
  process.stdout.write(delta);
});

const message = await stream.finalMessage();
console.log(`\nTokens used: ${message.usage.output_tokens}`);
```

**Step 1: open the stream.** `client.messages.stream()` takes the request and returns a stream object.

**Step 2: listen for text.** A delta is one incremental fragment of the reply. The `text` event hands the listener only that fragment, as a string. The alternative is to loop over every event, keep those of type `content_block_delta`, and check that the delta type is `text_delta`; `stream.on("text", ...)` removes that filtering.

**Step 3: write each fragment at once.** `process.stdout.write()` puts the fragment on screen immediately, so the reader sees the story appear as Claude produces it.

**Step 4: wait for the whole message.** Streaming does not cost you the finished object. `await stream.finalMessage()` resolves to the complete `Anthropic.Message`, including `usage.output_tokens`. It also serves as the way to wait for the end: completion, errors and aborts are all handled inside it, so there is no reason to build a `new Promise()` around `.on()` listeners.

Code that iterates over the raw events can get usage from the stream itself, by reading the `message_delta` event.